**Why does my agent creation call give up so fast in Go?**

*My `client.Messages.New()` calls retry on 5xx errors, but `client.Beta.Agents.New()` seems pickier. When does it actually retry?*

The Anthropic Go SDK retries some create methods, including the beta method `client.Beta.Agents.New()`, in just two situations. One is a 429 Too Many Requests response from the Claude API. The other is a failure to connect, where the SDK never sent the request at all.

The narrow rule exists to prevent duplicate resources. In both situations the API hasn't processed your request, so sending it again can't produce a second copy. Most other methods, such as `client.Messages.New()`, use a broader policy that also covers timeouts, 408, 409 and 5xx responses.